Events limited to one specific Zoom meeting arrive through `ZoomMtg.inMeetingServiceListener()` handlers, and registering them is the last of three steps. Before that, the user has joined in the browser through `ZoomMtg.init()` and `join()`. Earlier still, `GET /meetings/{meetingId}` supplied the meeting number and password, and an SDK signature (a JWT) was generated. The user initiates this sequence, which the partner-built Zoom plugin in anthropics/knowledge-work-plugins describes as the runtime flow of its REST API + Meeting SDK pattern.